**Worked example: launch graphics with Claude Design**

A marketer needs graphics for a fall release. She works in a Claude project named Brand voice, whose instructions treat the brand guidelines as rules, require approved lines word for word, and allow quotes, figures and customer names only from project files, with a flag when those files lack something. They also keep content from files marked DRAFT or EMBARGOED out of copy until she says it is public, and forbid posting or sending anything.

Claude Design, Claude's feature for laying out designs, is available in any chat. Her request has three parts:

- **Artboards.** One design that follows the brand guidelines, with a LinkedIn square, a LinkedIn wide image and a US Letter one-pager for sales.
- **Approved wording.** The quote and numbers marked approved in q2-customer-story.docx and the product line from approved-lines.md word for word, with a citation of the paragraph or line for each.
- **Claude's own words.** A list of assumptions and of any wording Claude wrote. Where the files lack what an artboard needs, Claude is to say so on the artboard and leave the space empty.

The design opens beside the chat as three artboards on one canvas.

She checks it before exporting, because a posted graphic is hard to correct. First she compares every quote, number and line with the file it came from, word for word. Next she reads Claude's list of its own wording, which must be approved or replaced. The headline turns out not to be an approved line, so she asks for the correction in the same chat.